**Q: The Claude Agent SDK for Python is a library, so I assume I should check the files in `scripts/` by importing them and calling their functions. Right?**

Not for that directory. In the claude-agent-sdk-python repository, the SDK proper is indeed a library, and you exercise it through `import claude_agent_sdk`. The `scripts/` directory is different: it holds command-line programs that the release workflows run. Because of that, the repo's `verify` skill (`.claude/skills/verify/SKILL.md`) says of these scripts, "Verify them by running them, not by importing them." So treat `download_cli.py`, `build_wheel.py` and `update_cli_version.py` as CLIs and invoke them as commands, inside the offline sandbox that the skill describes.